Mateo disagrees with a change that Claude pushed to his branch to get a test passing. His instinct is to revert it right away and move on, but a colleague who did that saw the same change return.

The commits come from PR Steward, the agent that pushes fixes to GitHub pull requests. After you revert a fix, PR Steward can make the same fix again, so the undo has two steps in a fixed order:

1. Stop PR Steward on the pull request. Remove the `claude-pr-steward-watching` label, or comment `@claude stop` as the whole comment.
2. Revert the commits by `Claude <noreply@anthropic.com>` that you want to undo.

Mateo can find the commits to revert in the progress comment that followed the push. If he muted PR Steward's comments, he looks for the fix in the pull request's commit list.